A suspended Claude Managed Agents sandbox on Kubernetes keeps occupying disk. Suspension comes by default half an hour after the session goes idle, when the worker in the sandbox pod stops (`sandbox.idleTimeout`), yet the `/workspace` volume lasts as long as the sandbox does. Out of the box, only the end of the session releases it. To have the dispatcher delete sandboxes after a number of idle days, change `dispatcher.retentionDays` in the settings file of the `cma-sandboxes` Helm chart; while it stays at its default of 0, no such cleanup runs.